**Worked example: one refactoring job in Claude Code, start to finish**

Maya wants to reorganize a project's folders, and she changes Claude Code's permission mode, the setting that controls how tool calls get approved, as the job progresses.

She begins in `plan` mode, which her CLI labels Plan, as the VS Code extension also does. In this mode Claude explores by reading files and running shell commands, within what her session allows.

When it's time to make changes, she uses `acceptEdits`. Claude Code now accepts file edits without asking, along with common filesystem commands like `mkdir`, `mv`, `cp`, and `touch`, as long as the paths are in the working directory or `additionalDirectories`.

One file that needs editing sits outside those directories. Maya already has an `Edit(*)` allow rule, but that form pre-approves the tool only in the working directories, as do `Write(*)` and `NotebookEdit(*)`. To pre-approve outside paths too, she writes the bare tool name:

```json
{
  "permissions": {
    "allow": ["Edit"]
  }
}
```

Some calls still aren't pre-approved by a bare name, such as writes to protected paths (`.git` and `.claude` are examples) and reads from network paths.

Later she finds she can't use `auto` mode. Her administrator set `permissions.disableAutoMode` to `"disable"` in managed settings, where it can't be overridden. The matching key for the `bypassPermissions` mode is `permissions.disableBypassPermissionsMode`, which takes the same value.